Unstructured Transform's listing in the Claude marketplace names five common uses for the document plugin. The first is feeding specification PDFs into a coding task. The second is grounding answers in policy or contract documents. The third is building a searchable Q&A corpus over enterprise files. The fourth is pulling structured fields from forms, invoices or contracts against a JSON schema. The fifth is preparing large document sets for a RAG pipeline.